An accessibility tester is drawing up a checklist for a demo shop's browser page, covering impatient double clicks, rejected actions, mistyped prices and use without sight of the screen. The web page rules in `RULES.md` of tinyshop, the sample shop in Anthropic's claude-cookbooks repository, give her a pass condition for each.

Rule 32 says that one click does one thing, and a second click while the first is still on its way does nothing. Rule 31 says that a refused action shows why and leaves the page as it was, meaning the same person, order and page of orders. Under rule 30, an amount that a person types is read to the cent or refused before anything is sent. Rule 35 requires every control to have a label that a screen reader reads out.